**A conversation at the desk: "There is no thinking in my capture"**

Mina had recorded forty chats from an order-lookup assistant running Claude Fable 5.1 through the Claude API. She wanted to test them against preserved thinking, the check that rejects a replayed `thinking` block when the `system` prompt, `tools` or earlier messages have been altered.

**Mina:** I counted the `thinking` blocks in the assistant turns and found almost none. Is the recorder broken?

**Tomas:** Not necessarily. With adaptive thinking a model may answer a short turn without thinking at all, and Claude Fable 5.1 often does at its default effort. A set of brief exchanges can come out empty. Also confirm your harness isn't stripping thinking before it sends, because then the check has nothing to verify.

**Mina:** It isn't. But half the chats are one question and one answer.

**Tomas:** Those can't show a break. A conversation's first request has no earlier blocks to replay.

**Mina:** So no breaks means we're fine?

**Tomas:** It means your production traffic has low exposure to the check. Report it in those words. It says nothing about whether the harness edits history.

**Mina:** How do I test the harness itself?

**Tomas:** Make a capture for that purpose. Either give the assistant tasks that need reasoning, such as reconciling several partial shipments, or record with `output_config.effort` raised. On Claude Fable 5.2 the value to use is `"max"`.

**Mina:** Could I simplify the tool list while I'm there?

**Tomas:** No. Apart from the tasks or the effort, send exactly what production sends.